The `system` prompt line that tells a Claude Managed Agents (beta) agent when to start a dynamic workflow run should carry a condition. Wording that has the agent start a run for every task is the mistake to avoid. Every agent in a run uses tokens, so runs should be kept to tasks that need them, for example a job that spans hundreds of documents.